A tax-deadline reminder service routes requests among Claude Haiku 5.5, Claude Sonnet 5.6 and Claude Opus 5.6. Its developer is building a lookup table with a yes/no column headed "can reason before answering" and can't decide which rows deserve a "no."

None of them do. Thinking, in which Claude works through a problem before answering, is available on every Claude model. It is listed for all models through the Messages API on the Claude API, Claude Platform on AWS, Amazon Bedrock, Amazon Bedrock (bedrock-runtime), Microsoft Foundry and both the Anthropic-managed and Google-managed versions of Claude Models on Google Cloud.

The table needs two different columns: each model's default setting, and the values that its `thinking` field accepts. Those vary. For example, `{"type": "disabled"}` works only on models that accept it, and where thinking is off by default the request has to set `thinking`.